An architecture studio runs a drawing-review assistant on the Claude API. Its developer keeps a private table of project documents and a nightly script that decides which ones have gone stale, and the script has become a chore to maintain.

Claude's Files API fits this job. It covers three operations: uploading a file, downloading a file, and referencing a file in messages sent to Claude. It also handles expiration, meaning the point at which a file lapses, through the parameter `expires_in_seconds`.

For the studio, the plan is to upload each project document through the Files API, reference it in the messages that ask Claude for a review, and control how long it lasts with `expires_in_seconds`. The Files API documentation on platform.claude.com lists the supported file types, which the developer should check against the studio's documents before building.